**One channel or the whole workspace?**

Some adjustments to Claude in Slack suit a single channel, such as answering in the language of the question. Others fit an entire workspace, such as keeping answers brief. Both scopes can be changed from code, and a channel's instructions add to its workspace's. Setup, removal, and Enterprise Grid are governed by Claude Tag's channel and workspace rules. The interface for these changes is the Claude Tag API, a beta offered to Claude Enterprise organizations.